**Running `server-composable.js` (MCP Inspector test servers)**

`server-composable.js` starts one of the MCP Inspector's composable test servers from a JSON config. Once the test servers are built, run it from the repo root:

```bash
node test-servers/build/server-composable.js --config test-servers/configs/<name>.json
```

The server prints its URL on stderr. When the port in the config is already in use, it binds the next free port, so the port should not be assumed. Add the printed URL as a server in the Inspector, with the Protocol Era (legacy or modern MCP) that matches the config.